**`error.details.error_code` in Delete External Storage**

`error.details.error_code` is the field in the response body where the Claude API's beta Delete External Storage endpoint reports its own error codes: `external_storage_in_use`, `external_storage_in_workspace_policy`, `invalid_storage_arn` and `sandbox_egress_restricted`. Those codes aren't the only possible failures. Like any method of the Claude API, Delete External Storage can also return the API's general HTTP errors.